**Filling in an "owner" column for each kind of Compliance API data**

*I'm writing our runbook and put "Anthropic" as the party controlling retention for all Claude Compliance API data. Correct?*

Only for part of it. Anthropic controls Activity Feed records, which are kept for 6 years. It also controls local session transcripts (sessions on users' machines) by default, until your organization sets a custom period and takes over.

Your organization is the controller for chat, file and project content, although a user can delete that content sooner. Claude Tag session transcripts are under your organization's control too.

Remote (cloud) session transcripts other than Claude Tag belong in a third group: your users control them by default, and your organization's retention policy also applies to sessions that Claude starts from a chat.